The first request from a library's book-recommendation kiosk to Claude Opus 5 on Amazon Bedrock comes back as HTTP 400:

```text
Invocation of model ID anthropic.claude-opus-5 with on-demand throughput isn’t supported. Retry your request with the ID or ARN of an inference profile that contains this model.
```

The developer sent `anthropic.claude-opus-5`, the base model ID, by itself. On the `bedrock-runtime` endpoint, an ID with no prefix fails this way in most AWS regions.

An inference profile ID is the base ID with a routing prefix and a period in front. Resending with `global.anthropic.claude-opus-5` follows the error's advice, and the full ARN of a profile containing the model is accepted too. Claude Opus 5 is also listed with `us`, `eu` and `au`, but not `jp`.